**Domain proof for live-app edits: trigger and scope**

Domain proof on a live Linked billing app (Claude Platform OAuth, beta) is requested only after an edit to the homepage or to a redirect URI. Once triggered, the Claude Console examines all of the app's domains, including those the edit didn't touch, and names any that the organization's proven domains don't cover; local redirect URIs aren't checked. Following such an edit, redirect URIs may live outside the homepage's domain if the organization proves each of their domains. With invoiced billing, no domain check follows a change.